**Must I use the standard folder names, or can I lay out the repo my way?**

*Everything for staging lives in `staging/`, including a vault.*

Your layout can work. While walking a directory, `ant apply` in the `ant` CLI takes a file's kind from the first rule that matches:

1. A top-level `type` field in the file.
2. The directory the file is directly in: `agents/`, `environments/`, `memory_stores/`, `deployments/` or `vaults/`.
3. A file name that starts with the kind, such as `environment_staging.md`.

In `staging/`, rule 2 never matches, so use rule 1 or rule 3. Vaults can't use rule 3: `vault_staging.yaml` sets no kind, because other tools call their secrets files `vault.yml`. Give that file `type: vault` or move it into `vaults/`. Vault files need CLI version 1.34.0 or later.